**Design review notes: an EFS plan for Google Cloud's Agent Platform**

These comments respond to a draft plan for adopting Enterprise Frontier Safeguards (EFS), which is in beta, on Google Cloud's Agent Platform.

*Draft: "Access Transparency will cover our Claude requests."* It won't. Requests to Claude Models on Google Cloud (Google managed) fall outside Access Transparency, so remove this assumption.

*Draft: "Eligibility: no limits."* Two limits belong here. Traffic containing protected health information (PHI) may not use EFS, and holding a Business Associate Agreement (BAA) with the cloud provider grants no exception. Separately, a company whose BAA is with Anthropic cannot currently get EFS for its organization on this platform.

*Draft: "Disable the old Cloud KMS key as soon as the new one is set."* Change this step. Whenever a key or bucket setting is replaced, removed, or turned off, the old resource has to stay functional with the access it was given, because data stored earlier still depends on it and Anthropic needs it.

*Draft: "Wait a fixed period, then clean up."* Read the time from the API. Retrieve the project's data controls, wait for the resource to be listed as retired, which happens once EFS no longer uses it for new data, and keep it until the expiry time shown. Field names vary by SDK language:

| API field | Java, PHP | C#, Go |
|---|---|---|
| `retired_keys` | `retiredKeys` | `RetiredKeys` |
| `retired_buckets` | `retiredBuckets` | `RetiredBuckets` |
| `expires_at` | `expiresAt` | `ExpiresAt` |